**Marketplace added, install still can't find it**

You added a plugin marketplace (a plugin catalog) to Claude Code, yet `/plugin install` keeps replying `Marketplace "<name>" not found`. In that case, suspect the spelling. The name after `@` in an install line such as `/plugin install <plugin>@<name>` needs checking against the names that Claude Code has registered. The session command that displays them is:

```text
/plugin marketplace list
```